Kenji is building an internal form that lets team leads at his retail company request access for their automation accounts. He needs to know which inputs the form has to collect before his backend makes the call.

The Claude API's beta Add Workspace To Service Account method takes two body parameters. `workspace_id` is a string holding the tagged ID of the workspace to add the service account to; tagged workspace IDs look like `wrkspc_...`. `workspace_role` is the role that the service account gets in that workspace.

```json
{
  "workspace_id": "workspace_id",
  "workspace_role": "workspace_user"
}
```

The service account itself is not named in the body. Its ID goes in the path, `POST /v1/organizations/service_accounts/{service_account_id}/workspaces`, so the form needs three inputs. His backend authenticates with an OAuth access token scoped to `org:admin`.